**Agent-written scripts under Managed Agents async tools**

With async tools, a Claude Managed Agents setting chosen when a session is created, the agent calls its tools through scripts that it writes itself. Anthropic's servers execute those scripts. The scripts stay invisible to the client, because no session event shows one. Every tool call that runs still emits its usual events, such as `agent.custom_tool_use` for a custom tool.

```python
session = client.beta.sessions.create(
    agent=AGENT_ID,
    environment_id=ENVIRONMENT_ID,
    async_tools={"type": "enabled"},
)
```

The Python call above creates such a session. No later session update can turn the setting on or off.